`grounding.py` is a module of the `merchant_agent` package in Anthropic's anthropics/commerce-agents repository, which contains the shared code of the Claude-based merchant agent. It holds the metrics and queue grounding rules and the `change_requested` detector, which the package's README describes as being "for the earlier models". Two other modules, `fencing.py` and `memory.py`, hold the `merchant_data` fence and the extraction prompt.